For Claude Managed Agents (beta), the `claude-api` Agent Skill documents how to create persistent agents, start sessions, stream events and handle tool confirmations. It also describes client patterns: lossless stream reconnect, the `processed_at` queued/processed gate, interrupt handling, file-mount pitfalls and credential handling. Deployment constraints are included too. The skill says which platforms support Managed Agents and points to the Messages API with tool use as the alternative on platforms that lack support.